**How can the API know my request will take over 10 minutes?**

*I got `streaming is required for operations that may take longer than 10 minutes` from my Go program. I figured the Claude API rejected it, but my prompt is tiny.*

The API never saw that request. The error comes from the Anthropic Go SDK itself, before anything is sent. For a non-streaming Messages request, the SDK looks at your `MaxTokens` value and estimates how long the call could take. When the estimate is above 10 minutes, it declines to send the request and returns the error you quoted.

Since the estimate is based on `MaxTokens`, a short prompt can still trigger it. The recommended fix is to stream the response by calling `client.Messages.NewStreaming()`.